**Can I leave out `type` when declaring an MCP server, since there's only one value?** *And is there an `authorization` slot in that object?*

Keep `type` in. In Claude Managed Agents (beta), every item of an agent's `mcp_servers` array defines one connection to a Model Context Protocol (MCP) server, and its three fields are all required: `type`, `name` and `url`. The value of `type` must be `"url"`.

```json
{"type": "url", "name": "github", "url": "https://api.githubcopilot.com/mcp/"}
```

As for authorization, you don't supply a token when you create the agent. Credentials arrive later, when a session is created with a reference to a preregistered vault. On Amazon Bedrock, AgentCore Gateways replace server URLs.